**A conversation about an overnight job that calls Claude**

Two engineers are planning a job that asks `claude-sonnet-5` for very long documents from a site with a flaky network link.

**Priya:** I wrote our HTTP client by hand. Do I lose anything by skipping the Anthropic SDK?

**Tomas:** The SDK sets a socket option for TCP keep-alive. In a direct Claude API integration you would set that yourself. On some networks it reduces the impact of idle connection timeouts.

**Priya:** Our link drops outright sometimes.

**Tomas:** Then look at the Message Batches API. You poll for the results, so nothing depends on one connection surviving from start to finish.

**Priya:** And for the single documents people request during the day? Handling stream events sounds like extra work.

**Tomas:** You can skip that part. The Python SDK reads the stream and hands back the finished `Message`, the same object a non-streaming call gives:

```python
client = anthropic.Anthropic()

with client.messages.stream(
    max_tokens=128000,
    messages=[{"role": "user", "content": "Draft the operations manual..."}],
    model="claude-sonnet-5",
) as stream:
    message = stream.get_final_message()
```

**Priya:** What if the server's own time limit is the problem?

**Tomas:** That can produce a `timeout_error`. Resumable Messages change the outcome if you enable them: the request ends in a 200 response whose `stop_reason` is `"server_timeout"`. The feature is in beta and has exceptions, so keep handling `timeout_error` too.